A longer prompt plus an extra tool definition costs input tokens on each main-agent call in each task, so turning a subagent into a tool affects more than that subagent's own tasks, and tokens per call deserve a look. Tasks that never involved the subagent should show no tool calls where nothing was delegated earlier; rerouted ones appear under "Paths that changed" in the variant comparison. Chained tasks, in which a later agent builds on the findings, reveal whether the structured result helps or drops detail from the former free-text summary. Step 4 of the skill in Anthropic's single-agent-loop-kit asks for this review of neighbours' tasks.